Which of Claude Opus 5.5, Claude Opus 5.6 and Claude Sonnet 5.6 can be called with retention set below 30 days? Claude Sonnet 5.6 and Claude Opus 5.5 carry no data-retention requirement. The remaining model refuses such requests with the data-retention 400, and it does the same under zero data retention (ZDR) unless Anthropic has authorized the organization to use that model with ZDR. Cloud platform users may have to enable 30-day retention before their calls go through. That model is Claude Opus 5.6.